Belvo MCP is a connector listed in the Claude marketplace at claude.com/marketplace/plugins/belvo. Once a person adds it to Claude, Claude can use that person's own financial information when they ask about their money. The connector carries the tagline "Understand your finances on your own terms." Belvo's listing invites users to ask Claude about their own financial life and says the answers are grounded in their real data.